Replanning shipping routes after a port closure takes many dependent steps, and a freight forwarder's planning agent on Claude Opus 4.8 loses the thread on the hardest cases. Finance won't approve a higher per-token rate.

Claude Opus 5 addresses this situation. It is aimed at complex agentic coding and enterprise work and is a step-change over Claude Opus 4.8. Its greatest strengths are deep reasoning, agentic and long-horizon work, and test-time compute scaling, meaning gains from spending more computation while answering.

As a drop-in upgrade it keeps the same feature set and the Opus 4.8 price of $5 input and $25 output per million tokens. That is half the cost of Claude Fable 5.1, though the Fable models remain the highest-capability tier. The agent should handle `stop_reason: "refusal"`, which Claude Opus 5's safety classifiers can return.